In the Claude for Manufacturing plugin, the `customer-inquiry-intake` skill tells Claude to preserve how a customer structured an RFQ, the customer's request for a price and date. A quantity given as a range or with price breaks is captured with that structure intact and is never averaged. An RFQ covering multiple parts with different dates is recorded as one inquiry holding multiple line items, and each line carries its own date.